**I've been treating NMI and ARI as measures of how well my batches mix after cross-system integration. Is that how the scvi-tools skill's sysVI reference classifies them?**

No. The sysVI batch-correction reference in the scvi-tools skill (bio-research plugin, anthropics/knowledge-work-plugins) puts NMI and ARI under biological conservation. It sorts its key metrics, listed alongside its scib-metrics benchmarking code, into two categories. Batch mixing consists of ASW_batch and graph connectivity. Biological conservation consists of NMI, ARI and ASW_label. Two of the names look alike but belong to different groups: ASW_batch counts toward batch mixing, while ASW_label counts toward biological conservation. To report how well your systems mix, the metrics to look at are ASW_batch and graph connectivity.